**Can I close the event stream as soon as `events.send()` returns for my interrupt? TypeScript, Claude Managed Agents.**

Keep it open. A session that receives `user.interrupt` runs on to a safe boundary, so the client should keep reading events until the session is truly done. Two events end the loop: `session.status_terminated`, or `session.status_idle` with a `stop_reason.type` other than `requires_action`.

```ts
for await (const event of stream) {
  if (event.type === 'session.status_terminated') break
  if (
    event.type === 'session.status_idle' &&
    event.stop_reason.type !== 'requires_action'
  ) break
}
```

An idle event whose stop reason is `requires_action` means the agent is waiting on something from your client, such as a tool confirmation, which is why the loop continues past it.